In Claude Platform's refusals and fallback feature, a refusal is a response whose `stop_reason` is `"refusal"`, meaning that the model declined the request. The value is easy to test in application code, which makes recovery possible: the app spots the refusal, resends the request to a second Claude model and carries the conversation forward on that model. A second model can usually answer, though success is not certain and it may decline as well.